Elicitation in the Model Context Protocol (MCP), where a server requests user input through the client, comes with no mandated user interaction model in the 2026-07-28 specification, so implementations can choose any interface pattern. Clients still have obligations. They MUST provide UI that makes clear which server is asking, respect user privacy, and offer clear decline and cancel options. For form mode, clients MUST let users review and modify responses before sending. For URL mode, they MUST clearly display the target domain or host and gather consent before navigating.